**Fixing a mail or console setting on a self-hosted Managed Agents server: find, fix, restart**

Correcting a bad mail or `console.url` setting in self-hosted Claude Managed Agents takes three steps. First, find the message in the server log, before any restart. On Docker Compose:

```
docker compose logs migrate cma-server
```

On Kubernetes:

```
kubectl -n cma-server logs -l anthropic.com/role=server --tail=-1 --prefix
```

Second, change the setting that the message points to. Third, restart the server. For the errors about mail, there is a second place to read the message: the `check-mail` command prints those too.